A backend developer named Ingrid gets a 400 error each time her service asks for the cases about flagged messages that Anthropic sent her company. The same URL works from her terminal. The difference is the service's shared HTTP client, which attaches an `anthropic-user-profile-id` header to every outgoing request.

On the Claude API's beta List Review Cases endpoint (`GET /v1/compliance/review/cases`), a request that sends the `anthropic-user-profile-id` header without the `user_profile_id` query parameter returns a 400 error.

Ingrid has two ways out. To list cases without a profile filter, she drops the header for this call. To list one user profile's cases, she sends the `user_profile_id` parameter, which returns only cases where a message belongs to that profile. The unfiltered request looks like this, with an Admin API key that has the `read:compliance_review_cases` scope:

```bash
curl https://api.anthropic.com/v1/compliance/review/cases \
    -H 'anthropic-version: 2026-10-21' \
    -H "Authorization: Bearer $ANTHROPIC_API_KEY"
```